The `list` method for Claude Tag Bundle credentials recovers an ID that has changed. A Bundle holds credentials for the outside services that Claude uses from Slack. If a person replaces a secret in claude.ai, the credential gets a new ID and the old one returns `404` from the Claude Tag API (beta, Claude Enterprise organizations only). The list includes credentials added outside the API, so the new ID appears in it. In the Anthropic Python SDK:

```python
import anthropic

client = anthropic.Anthropic()

credentials = client.beta.organization.claude_tag.bundles.credentials.list(
    "capp_011CZkZjLP1cWxj5EtMmdgbq"
)

for credential in credentials:
    print(credential.id, credential.display_name)
```